**Q: Do I get background tools and instant tools in separate Claude responses, or could they land together? Asking before I write the dispatcher for my Messages API loop.**

They can land together. In parallel tool use, Claude calls several tools in the same response, and some of those calls can be async, meaning that your application runs them in the background and delivers the final result later. A single response might hold a slow `run_tests` call beside a quick `list_packages` call.

Have the dispatcher decide per call, not per response: answer the quick one right away, and answer the slow one with a running result followed by a late result. Check that your model supports async tools. The SDK's tool runner doesn't support them, so your loop calls the Messages API itself.